**Worked example: one chat under two session rules**

This example follows a single chat in Chat and Cowork unified to show how the Claude Enterprise Analytics API counts it, first under the rule Anthropic announced on Nov 20, 2026, and then under the rule that change began replacing. All days are UTC days.

*The chat.* On Monday afternoon, the chat moves into a Cowork cloud sandbox, the environment where Claude runs code, and Claude successfully runs a Bash command. On Tuesday, the user returns and talks with Claude, but Claude runs no Bash command and neither creates nor edits a file. On Wednesday morning, Claude edits a file in the chat.

*New rule.* The chat counts as a session from the first time each UTC day that Claude successfully runs a Bash command or creates or edits a file in it, until that day ends. Monday's session begins at the Bash command and closes with the UTC day. Tuesday has no qualifying action, so the chat isn't counted as a session that day. Wednesday's session begins at the file edit.

*Old rule.* A chat counted as a session after it moved into the sandbox, including on later days. Here the move on Monday is what matters, and the chat's status carries on past Monday.

*Which rule applies.* That depends on whether this chat has switched. The new rule reaches chats gradually, an existing chat can switch later than a new one, and each chat keeps the old rule until it switches.